Claude Community Ambassadors, who lead local Claude communities as part of an Anthropic program, receive API credits from Anthropic every month. The credits are meant to power their demos. Ambassadors run live demos, prototype ideas and share what they know with their community, and Anthropic lists these activities under the heading "Build and experiment."